**What a multiagent session shares**

A multiagent session in Claude Managed Agents (beta) runs several agents that share the sandbox, the files in it, and the vault credentials. Giving those agents different roles, such as one that reads the web and one that changes records, therefore separates just their tools and their conversations. A stronger split takes two sessions, each with its own environment and its own vault. The application sits between them and passes only fixed fields, such as an order ID.